A medical director has changed how her plan wants certain requests decided and needs to know whether the automated review will follow the new rules or some older built-in logic. In Anthropic's Prior Authorization Review skill, decision logic is configurable in a file named rubric.md, and the Intake & Assessment subskill labels decision policy enforcement "CRITICAL". Claude is told to read rubric.md first, so that it understands the current policy, and not to make decisions before doing so. It applies the decision rules that rubric.md specifies and follows the evaluation order given there. Outdated or hardcoded decision logic is ruled out. The outcome remains a draft: the skill's recommendations require review and confirmation by appropriate professionals, and the payer stays responsible for final authorization decisions.